A strict tool, meaning a Claude API tool defined with `strict: true`, has its `input_schema` compiled into a grammar. The `input_schema` is the JSON Schema that describes the tool's parameters. The API then caches the tool schema temporarily, for a period of up to 24 hours. That period is measured from the last time the schema was used, not from the time it was first sent.